The Grafana Cloud plugin for Claude lists several tools beyond those for incidents, alerting, dashboards, and annotations. Its Claude marketplace listing names two find tools, `find_error_pattern_logs` and `find_slow_requests`, and two describe tools, `describe_infrastructure` and `describe_clickhouse_table`. The remaining names in this group are `ask_assistant`, `get_datasource`, `get_assertions`, and `generate_deeplink`.